The `ant` CLI's curl installer is how Windows developers can get the Claude API's command-line tool, as long as they run it inside Windows Subsystem for Linux (WSL):

```bash
curl -fsSL https://platform.claude.com/install/ant.sh | sh
```

One condition follows from this setup. If you then sign in with `ant auth login` inside WSL, run your code inside WSL as well, because that is how the code finds your sign-in.